# Design note: state and status messages for an MCP App export button

This note explains the behavior of an export button in a view, one rendered instance of an MCP App's UI in Claude. The button calls `app.downloadFile` from `@modelcontextprotocol/ext-apps`.

**Presence.** The click handler is attached only when `app.getHostCapabilities()?.downloadFile` is set. Otherwise the button is removed, so the user never sees it where Claude doesn't offer downloads.

**Pending state.** A `waiting` flag is raised before the call and lowered after it, and clicks are ignored in between. This keeps the view to one request at a time. If a second request from the same view went out while Claude's **Download file** dialog was open, one of the two would end with `isError: true`. An export with several files sends them together in one request.

**Messages.** The call sits in `try`/`catch`. In this TypeScript excerpt, `contents` is the array of files:

```ts
let message = "Download started.";
try {
  const { isError } = await app.downloadFile({ contents }, { timeout: 600_000 });
  if (isError) {
    message = "The download didn't finish.";
  }
} catch {
  message = "The download couldn't be confirmed.";
}
```

The `isError` message names no cause, because the result gives none. A request that Claude refused, a cancellation by the user, a dialog that Claude closed and a download that Claude couldn't start are indistinguishable in the result. The `catch` branch covers a rejected promise, which yields no result.

**Debugging.** When a failure comes with no dialog at all, the developer should check the file types that Claude refuses.